A platform engineer supporting a quant team is asked to set up an AI coding tool so that it knows which datasets exist, how strategies get tested, and how the team likes its code written.

The signal-exploration workflow in Anthropic's guide "The AI Investment Firm" handles this with a standing brief. Claude Code runs inside the research codebase itself, and the brief describes three things: the data catalog, the backtester that tests signals on historical data, and the coding conventions. From that starting point, the guide has Claude check new datasets, explore feature ideas, code signals and run backtests in the firm's data and tools. The engineer's task, following the guide, is to place Claude Code in the research codebase and write a brief covering those three subjects.